The list on the Claude plugins page (claude.ai/customize/plugins) draws on three origins: Anthropic's default marketplaces, the directory, and any plugins the user's organization provides. Directory plugins appear on the Free, Pro, Max, Ultra, Team, and Enterprise plans. There is a condition on Team and Enterprise: an Owner chooses which Anthropic sources the organization includes, so members see the directory only if their organization keeps it.